Usage reports on Zoom Phone charges are split by type of service. Call charges come from `GET /phone/reports/call_charges` (`GetCallChargesUsageReport`), fax charges from `GET /phone/reports/fax_charges` (`Getfaxchargesusagereport`), and SMS/MMS charges from `GET /phone/reports/sms_charges` (`GetSMSChargesUsageReport`). An operation logs report is available at `GET /phone/reports/operationlogs` (`getPSOperationLogs`). Together these four GET operations make up the Reports tag of the Zoom Phone API, according to the endpoint inventory in the partner-built Zoom plugin in anthropics/knowledge-work-plugins.